**Ten users per request, or the whole organization**

Ten is the largest number of chat creators that a single request to the Claude API compliance endpoint `GET /v1/compliance/apps/chats` can name. Naming none produces an org-wide query instead. The IDs come from `GET /v1/compliance/organizations/{org_uuid}/users`, and they are passed in the `user_ids[]` query parameter. Pairing that parameter with an `updated_at.*` filter is deprecated and stops being accepted after 2026-09-22.

```http
GET /v1/compliance/apps/chats?user_ids[]={user_id}
```